**MCP tool errors that Claude can fix**

An MCP (Model Context Protocol) tool error that Claude can fix on its own should explain how to correct the call. On a room booking server, a staff member wants a room at 2 p.m., and Claude gives the `book_room` tool the hour 2 when the tool expects 14. A suitable error message is: "Rooms can't be booked at 2 a.m. Use a 24-hour clock, such as 14 for 2 p.m." The second sentence hands Claude the format and the value to use.